Before his team adopts a prospecting add-on for Claude, Mateo, a sales operations analyst, is asked to write down exactly which tools it includes. His manager wants the names as published, without paraphrase.

For Clay, the listing in the Claude marketplace names seven tools:

- `find-and-enrich-contacts-at-company`
- `find-and-enrich-list-of-contacts`
- `find-and-enrich-company`
- `add-contact-data-points`
- `add-company-data-points`
- `get-credits-available`
- `get-existing-search`

Mateo can group them by how their names begin. Three start with `find-and-enrich`, two start with `add` and end in `data-points`, and two start with `get`. The Clay listing gives these names without a description of each tool, so his note records the names alone. For the overall purpose he can cite the listing's statement that Clay runs deep company and contact research inside a Claude conversation.